**I want tidy output, so my hill-climb runner waits for every case, sorts them, then saves `results.jsonl`. Any downside?**

Yes: a crash before that final save throws away every case that had already finished. In an eval hill-climbing loop for a Claude app (`/claude-api hillclimb`), a run can take minutes to hours, so that is real work to lose.

Write the file incrementally. `results.jsonl` holds one JSON object per line for each case and rep (a repeated run of the same case), and the runner should append that line as soon as the case completes. Every line identifies itself with keys such as `"prompt_id": "case_17"` and `"rep": 0`, and whatever was appended before a failure remains on disk.